Every night, a translation agency's software runs batches of product descriptions through Claude and should charge each run to the retailer that ordered it. Nobody is at a keyboard, and the team doesn't want the job to act as one of its employees.

Claude Platform OAuth, a Beta Service, has an identity meant for this. A service account is a non-human account in a Claude organization, which is an organization account with Anthropic. The one that matters here is the app's operator service account: the account that the back end authenticates as in order to bill a customer.

That account belongs to the agency's own Claude organization, where its OAuth app, the registration identifying the product to `auth.claude.com`, also lives. The retailer appears through a connection, the record tying the retailer's Claude organization to one of the agency's user profiles. Requests that bill a customer go to `https://api.anthropic.com`.